# Migration plan: moving a drafting service to Amazon Bedrock with Resumable Messages

A service that drafts long documents runs on the Claude API with `claude-opus-5-5` and Resumable Messages, which lets a paused turn continue from a token. The team plans to move it to Amazon Bedrock.

**Step 1: confirm the API and environment.** The feature is in beta on both Amazon Bedrock and Amazon Bedrock (bedrock-runtime). Neither offers it in AWS GovCloud. On bedrock-runtime it works only through InvokeModel, so any code path built on Converse has to be rewritten or left without resumption. Other beta targets, should the plan change, are Claude Platform on AWS, Microsoft Foundry, and Claude Models on Google Cloud in both its Anthropic managed and Google managed forms.

**Step 2: confirm the model.** `claude-opus-5-5` is supported. The feature's full model list is:

- Opus: `claude-opus-5-6`, `claude-opus-5-5`, `claude-opus-5`, `claude-opus-4-8`
- Sonnet: `claude-sonnet-5-6`, `claude-sonnet-5-5`, `claude-sonnet-5`
- Haiku: `claude-haiku-5-5`
- Fable: `claude-fable-5-2`, `claude-fable-5-1`, `claude-fable-5`
- Mythos: `claude-mythos-5-2`, `claude-mythos-5-1`, `claude-mythos-5`

**Step 3: record the beta status.** The beta header is `resumption-2026-10-08`. Use falls under the agreement with Anthropic, such as the Commercial Terms of Service, together with the Beta Services section of the Service Specific Terms. Enabling the feature also changes which instructions govern a stop: the resumption rules override the steps documented for other features.

**Step 4: reconsider fallback.** Someone proposed adding the Claude SDK's fallback middleware during the move. It rejects a request that enables Resumable Messages with an error, and automatic resuming doesn't work with it. Server-side fallback is the substitute where it is available, so availability must be checked for the new target. Under automatic resuming, only a turn's first request can fall back on the server.